A freelance developer named Tomasz is connecting a client's inventory system to Claude. His plan is to have each user paste an access token into a box, and he assumes any sign-in method that the MCP spec allows will work.

It won't, according to the auth reference in the `build-mcp-server` skill of Anthropic's mcp-server-dev plugin. Claude's MCP client supports a specific set of auth types, and not every spec-compliant flow works. The supported types are `oauth_dcr` (OAuth with Dynamic Client Registration), `oauth_cimd` (OAuth with a Client ID Metadata Document), `oauth_anthropic_creds`, `custom_connection` and `none`, which means authless.

Tomasz's idea is `static_bearer`, the user-pasted bearer token, and it is not supported. A pure machine-to-machine `client_credentials` grant without user consent is not supported either. He needs to pick one of the five listed types, and the full reference is at https://claude.com/docs/connectors/building/authentication.